Priya, a mobile developer at a tutoring company, has to let students enter video lessons from an Android app and let tutors open those lessons as the person in charge. She wants one short outline that covers both roles.

The Android Join/Start Pattern gives her that outline. It is an example document in the Meeting SDK skill of the partner-built Zoom plugin, a Claude plugin for planning, building and debugging Zoom integrations, kept in Anthropic's knowledge-work-plugins GitHub repository. The file is `partner-built/zoom-plugin/skills/meeting-sdk/android/examples/join-start-pattern.md`.

The document has three parts. "Join (attendee)" lists four steps for joining a Zoom meeting, which suits Priya's students. "Start (host)" lists three steps for starting a meeting, which suits her tutors. "Guardrails" lists three rules: keep the secret out of the app, normalize meeting identifiers as strings of digits, and treat SDK callback thread behavior as asynchronous without blocking the UI.